The escape notification draft in the `ncr-writeup` skill of Anthropic's Claude for Manufacturing plugin is a message to a customer who received nonconforming parts. Claude is told to produce it automatically, as the immediate next output after containment finds parts at a customer. Nobody has to remember it under time pressure, against a clock they are not watching. The skill calls this its single most valuable piece of automation, valuable "precisely because it is boring."